Double-encoding of meeting UUIDs is a rule in the partner-built Zoom plugin's "Minutes Calculation for Billing" guide. When a Zoom meeting UUID contains `/` or `//`, it must pass through `encodeURIComponent` twice before being placed in a Reports API URL. The guide's `getMeetingUsage` function checks for a slash and leaves IDs without one unchanged.

```javascript
// Note: Double-encode UUID if it contains / or //
const encodedId = meetingId.includes('/') 
  ? encodeURIComponent(encodeURIComponent(meetingId))
  : meetingId;
```